**Where do I set skills for a Managed Agents session? I can't find a field for them when I create the session.**

You're looking in the wrong place. In Claude Managed Agents, skills (reusable, filesystem-based packages of workflows and domain expertise) are attached to the agent definition, not to the session. Pass them in the `skills` array when you call `client.beta.agents.create()`, alongside `name`, `model` and `system`. Each entry in the array is a reference to one skill, either a pre-built Anthropic skill or a custom one from your organization:

```python
skills=[{"type": "anthropic", "skill_id": "xlsx"}]
```

The agent then uses its skills automatically when they're relevant to the task. Agent creation is in beta and uses `managed-agents-2026-04-01`.